**I figured retiring an MCP tunnel connect token was a `kubectl` job: delete the Secret and you're done. Is that how Claude Enterprise handles it?**

Revoking is a separate action in claude.ai, and someone with the Owner or Primary Owner role performs it. After every install has moved off the old token, ask that person to:

1. Open the tunnel's page from **Organization settings > Tunnels**.
2. Find the old token by the partial value shown as **Token**.
3. Open its three-dot menu and select **Revoke**.

Timing counts, since any install still using the token disconnects when it's revoked. Secret cleanup follows revocation: in each cluster that got a new Secret, delete the old one whose name you recorded. From then on, don't roll back to a revision naming an old Secret.